Three days of minute-by-minute Claude token counts take at least three requests, since the beta Usage and Cost Analytics API limits a request with `1m` buckets to 24 hours. Otherwise the limit is 31 days, so a longer period still gets cut into pieces. Each piece needs its own start, which must fall on or after 2026-01-01 and inside the most recent 456 days. That mandatory start is the `starting_at` parameter, on both `GET /v1/organizations/analytics/usage` and `GET /v1/organizations/analytics/cost`.